**I'm a contributor on our team's plugin, but I can't submit to the Claude plugin directory. Can I still run the portal's validation myself?**

Not in the portal. The Claude plugin directory's developer portal, at claude.ai/directory/manage, is open only to the people who can submit plugins, and the **Validate** button is part of its submission form. If you can't submit, ask a person who can to run **Validate** on the repository. What you can do on your own, with Claude Code installed, is run `claude plugin validate` locally. That command confirms that the plugin's files are well-formed, but it doesn't test the directory's requirements, so it can't stand in for the portal's validation.